The mods API is the only route by which a hook in a Claude Code mod acts outside its own code. A mod is a plugin of JavaScript or TypeScript event handlers, called hooks, that run inside Claude Code. Drawing, adding a command, calling a model, reading a file, starting a process, and making a network request all go through the mods API. Since no other path exists, Claude Code can list what a mod does before installation. Get the plugin's files, then run this and read the `hooks:` and `calls:` lines:

```bash
claude plugin validate ./some-mod
```